`--push-outcome-on-release` is an option of Claude Code's self-hosted runner. Since Claude Code 2.1.345, a slow push under this option can hold its session for up to 15 minutes, and a runner should be given at least 110 seconds to stop. That version also changed on-demand runners: they keep trying to register, and `/healthz` doesn't answer while they do, so a liveness probe should be allowed two minutes or more.